A Model Context Protocol (MCP) server that runs an agentic loop through sampling (requests for model output sent to the client) calls the tools itself and passes results back in follow-up sampling calls. One idea for removing that work was to let the client run the loop, with the server simply allowlisting its own tools in the request. SEP-1577, created on 2025-09-30, recorded this as a possible follow-up it did not adopt, using a dedicated tool definition of type `"server-tool"`:

```typescript
{
  type: "server-tool"; // MCP tool from same server.
  name: string;
}
```